A freelance interpreter carried an Android phone for work and had been using Claude from a laptop browser. Her colleagues with iPhones had it on their phones, and she wanted to know when she could have the same thing in her pocket. The answer came on July 16, 2024, when Anthropic announced the Claude Android app. That release meant Claude was available on three platforms: the web, iOS and Android. Anthropic presented the app as bringing Claude to Android users with full vision, multilingual and reasoning capabilities. For the interpreter, the date marked the point at which her Android phone joined the browser and the iPhone as a place to use Claude.